Which Opus models cost the least per token? At $4 input and $20 output per million tokens (MTok), the answer is Claude Opus 5.6 and Claude Opus 5.5, which undercut the $5 and $25 of Claude Opus 5 as well as the rates of earlier Opus versions. A cached prompt prefix is read for $0.20 / MTok on these two models, 0.05x their base input price. Writing that prefix costs $5 / MTok in the 5-minute prompt cache or $8 / MTok in the 1-hour prompt cache.